**Comparison: one uploaded clip versus a stored archive in Zoom AI Services Scribe**

Zoom AI Services Scribe transcribes uploaded or stored media. The `scribe` skill of the partner-built Zoom plugin, kept in the anthropics/knowledge-work-plugins repository, gives five high-level scenarios for it: on-demand clips, batches of stored archives, webhook-driven ETL (extract, transform, load) pipelines, re-transcription of exported Zoom recordings, and offline compliance or QA (quality assurance) workflows. The first two differ most plainly in scale.

| | On-demand clip | Stored archive |
|---|---|---|
| Scenario | A clip is transcribed after a user uploads one recording | Call archives stored in S3 are transcribed as a batch |
| Mode in the skill's core workflow | Fast mode, for one short file | Batch mode, for stored archives or large sets |
| Processing | Synchronous | Asynchronous |
| Request | `POST /aiservices/scribe/transcribe` | `POST /aiservices/scribe/jobs` |

The dividing line is not file count alone. Fast mode's formal API limits are `100 MB` and `2 hours`, but the skill advises batch mode for larger or less predictable media even when a file is still within the formal fast-mode size limit.

The compliance and QA scenario is described by what the workflow requires. The skill defines it as offline work that calls for three things: timestamps, channel separation and speaker hints.